**An unblocked request that HIPAA readiness still doesn't cover**

No error stops an organization with HIPAA readiness from sending a Claude Messages API request that contains one particular client-side toolset, yet the arrangement does not extend to it. The same toolset does qualify for zero data retention, under Legacy ZDR and the beta EFS ZDR (Enterprise Frontier Safeguards), because browser actions aren't run by Anthropic and page content isn't kept beyond standard API handling. It is the browser use tool, `browser` on `/v1/messages`.